**The `betas` and `edits` settings for layered context management (Claude API, Python)**

The `betas` list and the `context_management` `"edits"` array are what let tool-result clearing and compaction share one Claude API request. In the Claude Cookbook context engineering guide, published March 20, 2026, the research agent passed two beta flags and placed both edits in the same array, while the memory tool ran in that session too. Clearing drops old tool results, compaction summarizes the conversation, and memory stores notes outside the window.

```python
betas = ["context-management-2025-06-27", "compact-2026-01-12"]
context_management = {
    "edits": [
        {
            "type": "clear_tool_uses_20250919",
            "trigger": {"type": "input_tokens", "value": 200_000},
            "keep": {"type": "tool_uses", "value": 6},
            "clear_at_least": {"type": "input_tokens", "value": 30_000},
            "exclude_tools": ["memory"],
        },
        {
            "type": "compact_20260112",
            "trigger": {"type": "input_tokens", "value": 180_000},
        },
    ],
}
```

These numbers were demo tuning, not production advice.